Aiko patched a bug in her clone of the Claude Agent SDK for Python and wants an installable package to try in a separate test project. She knows that the published `claude-agent-sdk` package carries the Claude Code CLI inside it, and she was about to copy a CLI into her build by hand.

The repository has a build script for this job. It produces wheels, which are Python's installable package files, with the Claude Code CLI bundled. She installs the two build dependencies, `build` and `twine`, and then runs the script:

```bash
# Install build dependencies
pip install build twine

# Build wheel with bundled CLI
python scripts/build_wheel.py
```

If she needs something other than the default build, `python scripts/build_wheel.py --help` lists all the options that the script accepts.